**When the ip-legal cold-start interview runs**

The cold-start-interview skill in the ip-legal plugin of Anthropic's claude-for-legal repository is not meant to run on every session. It tells Claude to check the plugin config first, and states, "If it's populated, you're done." The config is the practice profile at `~/.claude/plugins/config/claude-for-legal/ip-legal/CLAUDE.md`, which describes the user's IP practice. A deliberate re-interview remains available through the `--redo` flag.